Calling other tools, giving the user a status report and replying to the user's next message all remain possible for Claude Opus 5.6 and other supported models while a slow tool is still working. This happens on the Messages API when the call is given more than one result. A call answered only once behaves differently, because the conversation stops until that one result shows up. The single-result kind is an ordinary call, and the multiple-result kind is an async call, provided by async tools.